**Procurement is slow here, and I've been told to request a fresh Compliance API key from every business unit before I can verify their Access Transparency logs. That's weeks of tickets. Is it really required?**

Skip the tickets if those units are child organizations under your parent organization. A single parent-organization key can read the Access Transparency transparency log of each child, which is enough to verify them all. You choose the child on each request by passing `organization_id`.

One condition applies: the child organization must be enrolled. The transparency log, a signed append-only record of Access Transparency events, is in beta, and Access Transparency is available to eligible customers. Plan on a separate verification with its own state for each child, even though the key is shared.